**Q: I build small apps with Claude most days and give it really detailed instructions. Any blind spot I should know about?**

Watch how much you evaluate the result. Anthropic's AI Fluency Index (February 2026) found that Claude.ai users became less evaluative when Claude produced artifacts, meaning apps, code, documents or interactive tools, even though they gave more direction.

Relative to non-artifact conversations, users were less likely to identify missing context (-5.2 percentage points), check facts (-3.7) or question the model's reasoning by asking it to explain its rationale (-3.1). Anthropic offered several possible explanations, including that polished work looks finished, or that users evaluate it outside the conversation, for example by running the code. Its advice is to pause on good-looking output and ask whether it is accurate and whether anything is missing.